**A plant network where the downloads can't be allowed**

The factory network that Ingrid administers can't be opened to `downloads.claude.ai`. Engineers there have Claude Desktop on third-party (3P) installed, but it keeps failing to fetch what it needs, and she has considered copying files over from an office laptop by hand.

The offline installer is the fix for a network that cannot allow these downloads. It includes both components that the app otherwise fetches from that host: the virtual machine workspace bundle and the Claude CLI binary, the agent helper that runs chats, tasks, and Code sessions.

Devices that already have the standard package need extra care. A Windows device follows the procedure called "Replace the standard package with the offline package on Windows". A Linux device follows "Switch between the standard and offline packages on Linux". Ingrid uses the one that matches each machine.